"Buy agents and products" is the part of the Claude Marketplace where customers purchase Claude-powered software from Anthropic's partners. The offerings include legal, finance and engineering tools powered by Claude. According to the marketplace, these tools can count toward a customer's existing Anthropic commitment. It is one of three parts of the marketplace, alongside plugins and service partners.